# Seeing which hooks are configured, and editing them mid-session

Ravi just joined a project where something reformats files after each of Claude's edits. He suspects a Claude Code hook, one of the user-defined commands that run automatically at lifecycle events, but he has been opening settings files one by one to find it.

Typing `/hooks` at the Claude Code prompt is the quicker route. The command opens a browser of configured hooks grouped by event, so Ravi can look under an event such as `PostToolUse` and see what is registered there.

Once he finds it, he wants to adjust the command while his session stays open. He can edit the settings file directly: Claude Code's file watcher normally picks up hook changes on its own while Claude Code is running. Running `/hooks` again lets him browse what is now configured.